**Claude's reach beyond one team at Prosper Global**

Prosper Global is a global humanitarian organization that runs more than 200 programs across 30+ countries. The Claude customer story about the organization centers on its Community Accountability Reporting Mechanism (CARM), the pathway through which program participants and the people living around them ask questions, make suggestions, or report that something has gone wrong. In a testing phase, CARM teams used Claude to translate, tag, and propose severity grades for that feedback.

The story also reports that the gains extended well beyond the CARM team. Emily Joy, a director on Prosper Global's corporate partnerships team, described them in terms of new work, pointing to "the work that Claude has enabled that just wouldn't have been possible before."

One example comes from monitoring, evaluation, and learning, a function the organization abbreviates as MEL. A research design on the MEL side had been estimated at roughly 280 person-hours. With Claude it was completed in about 20. The first figure is an estimate of the effort the design would require, and both numbers are approximate.

A second kind of gain concerns who can do the work. Joy said that staff without developer skills "are now able to run reports and get those questions answered that they would not have been able to self-serve before." Her statement is about access: employees who cannot write code were producing reports and answers on their own.